**Several outputs piled up for the same background call**

A test job on the Claude Messages API produced a progress line and then finished before your next request. Combine both outputs in a single block, separate the text with a line break, and use whichever `status` belongs to the latest output:

```json
{
  "type": "tool_result",
  "tool_use_id": "toolu_01",
  "content": "Job 12: 120 of 228 tests done so far.\nJob 12 has finished.",
  "status": "completed"
}
```

The initial `running` result stays apart, and later output is never merged into it. Async tools, which deliver slow results late, allow one `tool_result` per call in a message.